At a community radio station, a volunteer developer maintains an agent that loads the week's playlists into scheduling software. It runs on Claude Opus 4.6 with a 1440x900 screen, and she has assumed the captures are small enough because 1,440 is below the maximum width she remembers.

Two limits apply at once. For the computer use tool, models earlier than Claude Opus 4.7 accept screenshots of up to 1,568 pixels on the long edge and approximately 1.15 megapixels in total. Her image meets the first limit, but 1440 × 900 is about 1.3 megapixels and exceeds the second. She should shrink it until both are met and scale the returned coordinates back up.

Claude Opus 4.6 supports computer use only through the `computer_20251124` tool version, which needs a beta header. The larger limits of 2,576 pixels and 4,784 visual tokens begin with Claude Opus 4.7.